Two museums merged, and each kept its own Microsoft Entra tenant. Both run an audio-guide script writer on Azure that should call the Claude API with a managed identity. The engineer in charge is hunting for signing keys to copy into Anthropic's settings and hopes that a single entry will cover both museums.

With Workload Identity Federation, the record that describes the token's source is the federation issuer. For Microsoft Entra ID it uses discovery mode, because Entra publishes an OpenID Connect (OIDC) discovery document at the tenant-specific issuer URL:

```json
"jwks": { "type": "discovery" }
```

One entry is not enough, though. Every Entra tenant that is federated needs an issuer record of its own. The engineer registers two issuers, each with its own tenant ID in `https://login.microsoftonline.com/<TENANT_ID>/v2.0` (the URL form for v2.0 tokens), and each in discovery mode.